A research digest service pulls long papers from the web but needs only their key findings. Token usage climbs because entire pages and PDFs land in the context window.

Dynamic filtering, a capability of the Claude API's web fetch tool, addresses this: Claude can write and run code that filters what was fetched before it is loaded into context. Choosing tool version `web_fetch_20260209` or any later one turns it on. It is available with Claude 4.6 and later models and Claude Mythos Preview; Microsoft Foundry deployments hosted on Azure don't support it. In the Python SDK:

```python
client = anthropic.Anthropic()

response = client.messages.create(
    model="claude-opus-5-6",
    max_tokens=4096,
    messages=[
        {
            "role": "user",
            "content": "Fetch the content at https://example.com/research-paper and extract the key findings.",
        }
    ],
    tools=[{"type": "web_fetch_20260318", "name": "web_fetch"}],
)
print(response)
```

The basic version, `web_fetch_20250910`, does no such filtering.